Over 10 financial data providers are covered by pre-built integrations that speed up the development of AI agents for financial services, according to Anthropic's financial services guide to building autonomous AI agents. The integrations belong to a production-ready foundation that institutions can adopt in addition to using Claude in Amazon Bedrock. That foundation is Anthropic's Financial Analysis Solution, abbreviated FAS.